Finding the broken links and missing images on a website, and ending up with a short list of repairs, is the job of one plugin in the Claude marketplace. A site owner can point the check at the full website or limit it to a single page. The plugin that does this is named Broken Link Checker.